Invoices at a plumbing-supply wholesaler are matched to purchase orders by an agent on Claude Haiku 4.5. Wanting mid-task planning help, the developer names Haiku 4.5 as its own consultant and receives a `400 invalid_request_error` naming the pair.

The advisor tool (beta) on Claude Platform lets an executor, the model doing the work, consult an advisor model for guidance, but only in valid pairs. Claude Haiku 4.5 cannot advise a Haiku 4.5 executor. The `model` field inside the tool definition must be one of these:

- `claude-mythos-5-2`, `claude-mythos-5-1`, `claude-mythos-5`
- `claude-fable-5-2`, `claude-fable-5-1`, `claude-fable-5`
- `claude-opus-5-6`, `claude-opus-5-5`, `claude-opus-5`, `claude-opus-4-8`, `claude-opus-4-7`, `claude-opus-4-6`
- `claude-sonnet-5-6`, `claude-sonnet-5-5`, `claude-sonnet-5`, `claude-sonnet-4-6`
- `claude-haiku-5-5`

Staying in the Haiku family means choosing `claude-haiku-5-5`. Picking a Covered Model such as Claude Opus 5.6 brings a 30-day data retention requirement, unless the organization qualifies for zero data retention with it.